**Your store is ahead of the endpoint, or behind it**

Ahead: you hold a `cleared`, `renewed`, `changed`, or `attested` activity dated after the attestation that the Compliance API's Security posture endpoint still shows. A second activity close in time explains this, because near-simultaneous changes may be stored in either order, so the verdict is Expected. A lone activity is a Look into that goes to Anthropic support once. Behind: everything you hold predates the attestation, or you hold nothing. That Look into follows the placeholder rules, which stand in for the missing activity. The timestamp deciding both directions is `attested_at`.